**JVM tools under Anthropic Sandbox Runtime (srt)**

Anthropic Sandbox Runtime (srt), a tool that sandboxes processes and filters their network traffic through proxies, gives JVM-based tools special proxy handling on macOS and Linux. The Java Virtual Machine ignores `HTTPS_PROXY` and `NO_PROXY`. It selects a proxy from the `https.proxyHost` system properties, and it accepts a proxy credential only through `java.net.Authenticator`, since no environment variable exists for one. Left unhandled, tools such as Bazel's gRPC remote cache, Gradle and Maven would dial the target directly and fail, or reach the proxy without its token and get a 407.